**What's the minimum I have to put in my page to show a Claude sign-in button?**

Two pieces. The button's `<style>` block belongs in the page's `<head>`, and the `<a class="claude-button">` element belongs wherever the button should appear. Shortened, the page looks like this:

```html
<head>
  <style>
    /* .claude-button rules */
  </style>
</head>
<body>
  <a class="claude-button" href="/auth/claude">
    <!-- inline Claude logo SVG -->
    Sign in with Claude
  </a>
</body>
```

The `href` points to your back end's route that starts the sign-in. For Linked billing, it points to the route that starts the approval, such as `/claude/billing/link`, and the words are "Link your Claude organization". If your Content Security Policy doesn't allow inline styles, move the rules into your style sheet. Claude Platform OAuth, which these buttons start, is a prerelease Beta Service that can change and might not suit production use.